"How do I put my laptop back the way it was?" asks a developer at a wedding photography marketplace. She logged in to the `ant` CLI under an `admin` profile, exported an `org:admin` token for Claude Platform's Admin API, and cleared `ANTHROPIC_BASE_URL` first. The invites are now sent.

Cleanup has three steps. First, run `unset ANTHROPIC_AUTH_TOKEN`. Second, run `ant profile activate` with the profile that `ant profile list` marked `*` before the login. If none was marked, or `admin` was, activate another profile. If no other profile exists, log out of everything instead, knowing that this removes every profile and credential:

```bash
env -u ANTHROPIC_BASE_URL ant auth logout --all
```

Third, set `ANTHROPIC_BASE_URL` again if it had a value, or close the shell. Until then, calls from that shell skip the proxy or gateway that it named.